**When every part of a page is shouting**

A bakery owner asks for a new homepage and gets back a draft with a bright banner, animated pastries, patterned borders and three loud fonts. Nothing sticks in her memory because everything competes for attention.

The frontend-design skill, a set of design instructions for Claude in Anthropic's claude-plugins-official repository, addresses this with a short rule: "Spend your boldness in one place." It spells the rule out in three steps. One element gets to be the memorable thing. Everything around that element stays quiet and disciplined. Any decoration that does not serve the brief, meaning the client's description of what they want, gets cut.

For the bakery, that could mean a single striking image of the bread carries the page, while the borders and extra fonts go away.